Keeping a workflow toolkit inside the organization and sharing it with outsiders are both possible in Claude Cowork. A team that wants others to be able to install its work publishes it to a marketplace, while a team that doesn't leaves it private to its org. Either choice is open for a Claude Cowork plugin that the team has built itself.